**Keeping Code conversations, checkpoints, and large tool outputs**

Preserving a user's Code session conversations, checkpoints, and large tool outputs in Claude Desktop on third-party (3P) takes a Claude Code change in addition to the app's session retention keys. The change belongs in the Claude Code managed settings on the user's devices, on every SSH host and WSL distribution where the user runs Code sessions, and in server-managed settings or the `code` settings of a Claude apps gateway when the sessions receive them. In each place, the administrator sets `cleanupPeriodDays` to `36500`, in the same deployment as any needed `parentSettingsBehavior` and `forceLoginOrgUUID` changes.